Rafael heads operations at a regional furniture retailer and is not a programmer. Someone forwarded him a link about packaging routines for Claude, and he wondered whether it was aimed at people like him or only at engineers.

Anthropic names four audiences for "A complete guide to building skills for Claude," published January 29, 2026, where skills are workflows taught to Claude once and applied consistently. They are developers who want Claude to follow specific workflows consistently, MCP connector builders adding workflow knowledge to their integrations, power users automating repeatable tasks, and teams looking to standardize how Claude works across their organization. Rafael, who wants every store to get the same results from Claude, falls under the last group, and his analyst who automates weekly tasks fits the power-user group.